**Q: Sessions are drained. What are the kubectl commands to shut down sandboxes for a self-hosted Claude Managed Agents upgrade?**

Stop the dispatcher, which is the component that manages sandboxes, wait for its running pods to go away, and then delete the sandbox pods:

```bash
kubectl -n cma scale deployment cma-dispatcher --replicas=0
kubectl -n cma wait --for=delete pod -l anthropic.com/role=dispatcher \
  --field-selector=status.phase=Running --timeout=2m
kubectl -n cma delete pod -l anthropic.com/role=sandbox
```

Run the three commands once per environment. The only thing that changes between runs is the namespace after `-n`.

Keep your servers running while you do this, because sandboxes stopped without a running server lose unsaved memory store files. The servers are scaled down afterward.